Two people send requests to Claude through the QuickDesign skill. A bakery owner writes, "Make the three clips have the same voice." A theatre publicist asks to dub a custom voice over a Seedance video.

The skill's voice-continuity reference treats these differently. When a user says "voice continuity", "same voice" or "use this audio as reference", it tells Claude to think of `--reference-audio`, the QuickDesign CLI flag for the `audio_urls` parameter of Seedance 2.0 R2V (reference-to-video), and not text-to-speech (TTS). The baker's request falls there. TTS plus voice cloning plus lipsync is reserved for cases where the user explicitly wants a scripted voice, such as dubbing a custom voice over Seedance video, which describes the publicist's request. That chain is not meant for keeping a character's voice consistent.